**Q: Since Claude Haiku 4.5 discards past thinking, does it clear out old tool output too? Some of our results are huge.**

No. Only the previous thinking block is dropped. On Claude Haiku 4.5 and other models that strip previous thinking blocks, the new `user` turn after a tool use cycle still carries the tools configuration, earlier user messages, Claude's text responses, the tool use block and the tool result. All of them keep counting toward the context window. The fresh thinking block that Claude writes in the current `assistant` turn counts as well.

For bulky results, the Claude API's context editing feature offers tool result clearing, which clears old tool results in agentic workflows.